A recording studio's booking system has a lead agent with three helpers: rooms, engineers and invoices. The developer meant to move only the invoice helper forward, but afterward the room helper was also running a newer configuration that nobody had planned to roll out.

The lead agent is a coordinator in Claude Managed Agents, which is in beta on Amazon Bedrock, and each entry in its agent list can carry a `version` (C#, Go: `Version`). An update replaces that list. When the developer retyped it, the room helper's entry went out with no `version`, and an entry without a version moves to that agent's latest one.

To hold the helpers in place, send the whole list, name the new version for the invoice helper, and repeat the intended `version` on the room and engineer entries.